Claude Mythos 5.2, Claude Mythos 5.1, and Claude Mythos 5 share their own set of rate limits on the Claude API. The limits listed for Claude Fable 5.2 and for the Claude Fable 5.1/Fable 5 group do not cover them, so the Fable figures for requests, input tokens, and output tokens per minute should not be read as Mythos figures. Traffic to any of the three Mythos models counts against the one set they have in common.